OpenTelemetry, the standard that the Claude API and the Anthropic SDK use for tracing, is vendor-neutral and supported by most observability platforms. Two of its terms matter when reading Claude Platform tracing data. A *trace* is the full record of one request as it passes through a system. A *span* is a single step in that trace, for example a model request or a tool use.